**Demo docs for Zoom's React Native Meeting SDK wrapper: version and toolchain caveat**

The demo notes for Zoom's React Native Meeting SDK wrapper contain setup that depends on the version, for example artifact handling for versions before `6.4.5`. They also include a non-Expo limitation. Both points are reported in the troubleshooting notes of the partner-built Zoom plugin for Claude, kept in the anthropics/knowledge-work-plugins repository, which advise keeping integration guides version-scoped so that upgrades do not rest on false assumptions.